**From spreadsheet export to a readable report**

A regional bakery chain's operations manager, Farid, exports sales as CSV files and spends Mondays building charts by hand. His developer wants to automate this but is unsure whether to deliver a document or put the analysis in team chat.

The Claude Cookbook has a Claude Managed Agents recipe for each choice, both from April 2026. "Build a data analyst agent with Claude Managed Agents" turns a CSV into a narrative HTML report with interactive charts, using a sandboxed environment and file mounting to give the agent the data. "Build a Slack data analyst bot with Claude Managed Agents" lets someone mention the bot with a CSV and receive an analysis report in the thread, with multi-turn follow-ups on the same session. A standalone weekly report points to the first recipe. If Farid wants to ask follow-up questions in Slack, the second fits.